After a merger, a ferry operator has two linked organizations under one Claude Enterprise parent. The developer's report shows connected tools for the original company only, though her Compliance Access Key covers the parent.

Each Plugins API or Connectors API call reads a single organization. By default, a parent-level key reads the linked organization it was created in. The `organization_id` query parameter picks another, and it accepts the linked organization's UUID or its `org_`-prefixed ID:

```http
GET /v1/organizations/connectors?organization_id=5a1b2c3d-4e5f-6789-abcd-ef0123456789
anthropic-beta: ce-connectors-2026-09-16
```

Two other kinds of key behave differently. One with no organization of its own must always pass `organization_id`. One restricted to a single organization reads only that organization.

These reads require `read:compliance_org_data` and the Compliance API on. The Connectors API is in beta for Claude Enterprise, needs the header shown, and isn't available with HIPAA readiness enabled.